**Preserved thinking: what a thinking block depends on**

When application code sends Claude's thinking blocks back with a conversation, Claude can build on reasoning from earlier turns. Preserved thinking is the Claude API feature that decides, on models that run the prefix check, which returned blocks the model may use. Usable blocks remain in the context window and are billed as input. For this to work, each assistant turn should go back exactly as the API returned it.

The feature is stable on nine models: `claude-fable-5-2`, `claude-mythos-5-2`, `claude-fable-5-1`, `claude-mythos-5-1`, `claude-opus-5-6`, `claude-opus-5-5`, `claude-sonnet-5-6`, `claude-sonnet-5-5` and `claude-haiku-5-5`.

On these models a thinking block has three ties.

The first is its prefix, meaning everything that came before it: `system`, `tools` and every earlier message. The prefix check tests whether that material is unchanged. If any part differs, the block fails the check and the request can come back with a 400 error. Code that manages history should therefore only add to a conversation.

The second tie is the model. A given model reads the thinking blocks of only some other models, so a block written by one model may be unusable by the next.

The third is the account. Blocks from some models, though not all, are bound to an account.

Of the three, the prefix is the one that ordinary request-building code touches on every turn. An application that rewrites its system prompt between requests, or edits an old user message, has changed what came before the later thinking blocks, and those blocks no longer pass the check.